`anthropic.BetaSessionNewParams` describes a new Claude Managed Agents session in the Go SDK's beta API. For an agent that uses MCP servers, a call to `client.Beta.Sessions.New` can combine four of its fields. `Agent` names the agent to run, `EnvironmentID` takes `environment.ID`, `VaultIDs` lists the vaults with the MCP credentials, and `AsyncTools` carries the async tools setting. The agent must already exist before the session is created.

```go
session, err := client.Beta.Sessions.New(ctx, anthropic.BetaSessionNewParams{
    Agent: anthropic.BetaSessionNewParamsAgentUnion{
        OfBetaManagedAgentsAgent: &anthropic.BetaManagedAgentsAgentParams{
            ID:      agent.ID,
            Version: anthropic.Int(agent.Version),
        },
    },
    EnvironmentID: environment.ID,
    VaultIDs:      []string{vault.ID},
    AsyncTools: anthropic.BetaManagedAgentsSessionAsyncToolsParamsUnion{
        OfEnabled: &anthropic.BetaManagedAgentsSessionAsyncToolsEnabledParams{},
    },
})
```